**Deciding who won each difference in the toml migration**

Where a rulebook-guided port and a from-scratch port of toml 0.10.2's `encoder.py` disagreed, each disagreement needed a ruling. A win for the rulebook port (Translation A) was labelled "rulebook right", and a win for the independent port (Translation B) "native right". Cases with no single winner were marked "both defensible" or "both wrong". Rulebook gaps uncovered along the way were written up as amendments with numbers. This four-verdict scheme belongs to the run1-toml difference report in Anthropic's `code-migration-kit-with-claude-code` repository.